Having Claude create a 3D model of a physical object consumes more usage than a typical chat, and that consumption comes out of the plan's usage limits. Subscribers on Pro, Max, and Ultra, the plans where the feature is offered in beta, can expect this whenever they make a design with Claude 3D Builds.